A research group budgeting beyond its first year should know that free Standard seats and $15 Premium seats are a promotion lasting 12 months from sign-up. Once that period ends, the seats renew at whatever the plan's price is at that time, and Anthropic has said that admins will be notified beforehand. This renewal rule applies to Anthropic's Claude Team plan for scientists.